A network engineer at a hotel chain is drawing an integration diagram for the company's Claude Enterprise rollout. One colleague wants a service that screens prompts and another wants a script that exports records. The engineer needs to know which way each arrow points.

The arrows run in opposite directions. With Inference hooks, the screening feature, Anthropic calls the organization: it sends an HTTPS `POST` carrying the conversation transcript to the configured AI security server, which the organization or its security vendor operates, and the server answers with allow or deny. Once the organization generates its signing secret, each request is signed according to the Standard Webhooks specification, so the server can verify that it came from Anthropic.

With the Compliance API, the export feature, the organization calls Anthropic's API. The screening service therefore receives requests, while the export script sends them.